# Leaving the key out is not the same as emptying it

Dmitri never configured remote connections for his company's Claude Desktop on third-party (3P), yet one developer has Claude running on a server. Dmitri wants the feature firmly off for now.

The feature is SSH remote sessions (Claude Desktop 1.40609.0 or later), which run the Claude Code engine on an SSH host. The `sshHostAllowlist` key controls them. Unset means off, unless a Claude Code managed-settings `sshHostAllowlist` on the device allows hosts, which is what happened here. Dmitri therefore delivers an empty array:

```json
{
  "sshHostAllowlist": []
}
```

`[]` means off, and when an administrator delivers it, it also overrides that Claude Code allowlist. Later he can set `["*"]` to allow any host, or a list such as `["build01.corp.example.com", "*.dev.example.com"]` to allow only matching hosts. A value that is not an array of strings counts as `[]`.